**Q: We're building the worker for a `self_hosted` environment in Claude Managed Agents. I assume we have to implement all eight built-in tools ourselves, web search and web fetch included?**

No, the two web tools are not yours to run. In the prebuilt toolset `agent_toolset_20260401`, `web_search` and `web_fetch` always run on Anthropic's servers, and the environment type makes no difference. What changes between environments is the file and bash tools: in a `cloud` environment Anthropic runs them on the session's container, and in a `self_hosted` environment your worker supplies and runs them. A self-hosted environment also places no limit on what the web tools reach, so restrict them with `allowed_domains` or `blocked_domains` on each tool's `configs` entry.